**Reconnecting a Claude Desktop SSH session after sleep or a network drop**

Following sleep or a lost network, Claude Desktop may give up its automatic attempts to reach the remote machine and leave the next attempt to you. The **Retry** button makes that attempt. Should it not succeed, open a terminal on your computer (PowerShell on Windows) and run `ssh` against the host, which shows whether the connection fails outside Desktop as well. The message that marks this state reads `Can’t reach <host>, and automatic retries have stopped.`